Moody's Credit MCP names Relationship Management and Ratings Advisory as two of its uses on the Claude marketplace. In Relationship Management, the listing says it serves to "quickly evaluate credit health to support informed engagement and credit structuring." In Ratings Advisory, its stated role is to "align issuer details with ratings methodologies and peer benchmarks."